There is no point asking a customer five questions about a part the plant cannot make, so the Claude for Manufacturing quoting chain can recommend a no-bid, with the specific reason, before engaging the customer at all. This early stop requires a violation that follows from stated facts; a concern that depends on a missing field is passed on to the step 5 scoring instead. The inquiry remains open, and the estimator may override the stop. This constraint check is step 3 of the `rfq-to-quote` skill.